**After weeks of sessions, my agent's memory store is a jumble of notes. Does Claude Managed Agents have anything to tidy it?**

That job is called Dreams. A memory store is the collection of text documents that an agent reads and writes so that information lasts across sessions, and Dreams exists to reorganize it.

The job takes two inputs: a memory store and transcripts of past sessions. From those it writes its output, a new and reorganized memory store. Note the word "new": the result of Dreams is another memory store, built from what your jumbled store holds together with what happened in the earlier sessions.